**Controlling which Claude Code policy file merges last**

To make one piece of a split Claude Code managed policy merge after another, give it a name that sorts later alphabetically. A numeric prefix does this plainly, as with `10-telemetry.json` followed by `20-security.json`. The ordering applies to files in `managed-settings.d/`, all of which merge after the main `managed-settings.json`. If a policy file in the directory seems to have no effect, check its name, since Claude Code skips any hidden file and any file lacking the `.json` ending.